Eighteen of the nineteen dimension fields come back `null` when Claude usage is grouped by model alone with `group_by=["model"]`. The empty ones are `api_key_id`, `workspace_id`, `service_tier`, `actor`, `actor_type`, `product`, `context_window`, `inference_geo`, `speed`, `agent_id`, `environment_id`, `deployment_id`, `session_id`, `user_profile_id`, `rbac_group_id`, `slack_channel_id`, `claude_tag_category` and `claude_tag_user_id`. Only `model` can hold a value in that case. All of these fields sit in the `group` object of a usage row from the beta Usage and Cost Analytics API.